**How an uploaded file reaches the model**

To have the model receive a file during a session, use that file in a message. A self-hosted Claude Managed Agents server then includes it in the requests that it makes to the model for that session. Clients upload the file once through the Files API (preview) and refer to it by ID. The two block types that trigger this inclusion are `image` and `document`.